**`$.fs` in the Claude Code mods API**

`$.fs` is the file system namespace of the mods API, the `$` object passed to each hook of a Claude Code mod. Its methods for files and directories are `read(path)`, `write(path, text)`, `exists(path)`, `stat(path)`, and `list(path)`. A relative path given to `$.fs` resolves against the session's working directory. When the hook is handling a subagent's event, it resolves against that subagent's working directory instead. The `$.process` namespace follows the same path rule.

```javascript
// Inside a hook
await $.fs.write('notes.txt', 'Session started')
```